Educators who want their students to learn how to build, moment by moment, a cognitive environment where a person and an AI collaborate well can find that topic on Claude Academy. It takes up a 30-minute lesson, the third one in the Teaching AI Fluency course. That lesson is titled "The Description-Discernment loop", after the loop that handles the ongoing, iterative side of working with AI.